`message_stop` is the last Server-Sent Event (SSE) of a Claude Messages API stream, and its data is simply `{"type":"message_stop"}`. The stop reason and the output token count come in the event before it, `message_delta`, at `delta.stop_reason` and `usage.output_tokens`. In the example below the reason is `end_turn` and the count is 12.

```
event: message_delta
data: {"type":"message_delta","delta":{"stop_reason":"end_turn"},"usage":{"output_tokens":12}}

event: message_stop
data: {"type":"message_stop"}
```